**Sticky routing versus fallback state**

Sticky routing and fallback state are easy to mix up because their result is identical: after one Claude model refuses and another answers, the conversation stays with the model that answered. They differ in which kind of fallback on Claude Platform they belong to.

| Mechanism | Kind of fallback |
| --- | --- |
| Sticky routing | Server-side fallback |
| Fallback state | Client-side fallback |

Knowing which kind an application uses tells you which of the two terms applies to it.